`inferenceFoundryTenantId` and `inferenceFoundryClientId` identify the Microsoft Entra ID app registration that Claude Desktop on 3P uses for in-app sign-in to Microsoft Foundry. The first holds the Directory (tenant) ID of the app registration that has the Cognitive Services scope. The second holds the registration's Application (client) ID. Both are strings, available since version 1.9255.0, and are shown as **Entra ID tenant ID** and **Entra ID client ID**.